Two habits of a warehouse-operations agent on the Claude API (Claude Sonnet 5.5) keep costing it earlier reasoning. It summarizes old turns in the background while work continues, and its inventory connector periodically sends a fresh tool list. The developer wants to rewrite both so that nothing already sent changes.

Preserved thinking ties each `thinking` block's `signature` to the `system` prompt, `tools` and messages that preceded it, so edits to those invalidate later reasoning. These two habits have no natural append-only form without betas. Background and keep-tail compaction (a summary plus verbatim recent turns) need `compact-2026-09-04`. A re-listing connector, or a changed definition under the same tool name, needs `inline-tools-2026-09-15`. A rename-and-withdraw form exists for tools but is rarely worth it. The developer checks each beta's availability for the model and platform first. Where neither is usable, the remaining step is measuring the cost and choosing a `prefix_mismatch_behavior` value.